**Q: I figured running Claude Approvals in observe mode costs nothing, since it isn't gating anything yet. True?**

Not necessarily. Claude Approvals, the Claude Ship agent that applies a team's approval policy file, has no base charge, but two things in a policy can generate costs. Any classifiers in the policy are billed on the tokens they use. And a policy that uses Claude's review triggers a Code Review, Claude Ship's pull request review, which is billed. That holds even in observe mode. What a team pays for Claude Approvals therefore depends on what its policy contains.